**Q: Test run is over and I have a Claude Managed Agents vault I no longer want in use. Do I have to build a params object in Java to retire it?**

No builder is needed. Retiring a vault, the object that stores MCP server credentials for Claude Managed Agents, takes one call to the archive method with the vault's ID as the argument. The method is in the beta namespace of the Anthropic Java SDK:

```java
client.beta().vaults().archive(vault.id());
```

Here `vault` is the object returned earlier by `client.beta().vaults().create(...)`, and `vault.id()` is its ID, which begins with `vlt_`. Call `archive` directly on `vaults()`. The nested `vaults().credentials()` is where you create and update the individual credentials inside a vault.